**Our Managed Agents sessions have to use a specific agent version, plus a vault and a memory store. All of it lives in Terraform. What do I need to export?**

Start with the two required values, the agent's `id` and the `environment_id`. Then add outputs for the three optional items, since your sessions use all of them:

* the agent's `version`, which names the version you want
* the `vault_ids`, which name your vault
* the memory stores, which the session mounts as `resources`

A session that doesn't use a given option can leave it out. Because the Anthropic Terraform provider has no session resource, these values travel as outputs from your configuration to the code that creates the session with the SDK.